**$100 on Pro, $250 on Max**

An existing Max subscriber was offered $250 and an existing Pro subscriber $100, each as a one-time credit. Anthropic stated that the credit stands apart from usage limits and is subject to terms. The offer came in the Claude changelog entry announcing that a feature had left research preview, and the credit applies to that feature: Claude Code cloud sessions, formerly Claude Code on the web.